**Reinstalling plugin dependencies only when `package.json` changes**

A Claude Code plugin that installs its own Node.js packages can compare the `package.json` in its install directory, `${CLAUDE_PLUGIN_ROOT}`, with a copy in its persistent data directory, `${CLAUDE_PLUGIN_DATA}`. If the copy is missing or different, the command below copies the file and runs `npm install` there. If that step fails, it removes the copy. Marketplace-installed plugins may not need this, because eligible dependencies are installed for them.

```bash
diff -q "${CLAUDE_PLUGIN_ROOT}/package.json" "${CLAUDE_PLUGIN_DATA}/package.json" >/dev/null 2>&1 || (cd "${CLAUDE_PLUGIN_DATA}" && cp "${CLAUDE_PLUGIN_ROOT}/package.json" . && npm install) || rm -f "${CLAUDE_PLUGIN_DATA}/package.json"
```

The command goes in `hooks/hooks.json` as a `SessionStart` hook of type `command`.